Two merging design studios plan to consolidate on one Slack workspace and disconnect the other. Before the cutover, a developer checks whether the work Claude did in the old channels can still be fetched afterward.

It can't be. Claude Tag session transcripts, which are sessions in the cloud, have no default retention period, and their lifetime is tied to the channel or Slack workspace. Three actions delete them: removing a channel, deleting the channel in Slack, and disconnecting a Slack workspace. After any of these, Claude Platform's Compliance API cannot return the transcripts.

The studio controls these actions, so it can export first and disconnect second. For ongoing protection, an integration that must retain Claude Tag transcripts should write them to its own archive as it ingests them. The Compliance API's session transcript endpoints serve Claude Enterprise data only.